**Q: I want to search my old chats in Claude Desktop, hit "Select all" in Recents, and delete the lot. Safe?**

Read the selection first. Claude Desktop v20.10192.0 (2026-12-29) improved "Select all" in Recents for third-party (3P) deployments: after a search, it took fewer chats that only nearly matched what you had typed.

Near matches didn't vanish completely. "Select all" could still take some of them, for example when you searched for "§ 6" or "5 %". A bulk delete could then remove chats that you never meant to include, so check the list of selected chats before you delete.